A support operations lead, Kenji, wants to bill other departments for the triage skill his team built. He finds that it is heavily used but shows no spend at all, and he wonders whether the figure is safe to put on an invoice.

He is reading `estimated_overage_spend` from the Claude API's Get Skill Usage endpoint (`GET /v1/organizations/analytics/skills`; Claude Enterprise plan, API key with `read:analytics`). The field covers overage only. Usage covered by included seat allowances bills nothing and allocates $0 there, however popular the skill.

It is also an estimate, not a billing number, and the method differs by product. Claude Code, Cowork and Office Agent spend use request-level skill attribution, while claude.ai chat spend is approximated proportionally to skill-invoking messages. For usage value regardless of funding, Kenji can read `attributed_list_price` on the same row.